**A bad SQL string reached my tool during a long conversation. How can I find the piece of Claude's code that sent it?**

Follow `caller.tool_id`. With programmatic tool calling on the Claude API (code execution tool `code_execution_20260120` or later), the script appears in a `server_tool_use` block, and each `tool_use` block that the script produced points back to that block's `id`:

```json
{"type": "server_tool_use", "id": "srvtoolu_abc123", "name": "code_execution",
 "input": {"code": "..."}}
```

```json
{"type": "tool_use", "id": "toolu_xyz789", "name": "query_database",
 "input": {"sql": "<sql>"},
 "caller": {"type": "code_execution_20260120", "tool_id": "srvtoolu_abc123"}}
```

Find the `server_tool_use` block with the matching `id` and read its `input.code`. If the offending block's `caller` is simply `{"type": "direct"}`, no script was involved: Claude called the tool directly.